# How to write a Claude model ID for Amazon Bedrock's `bedrock-runtime` endpoint

Calling a Claude model on `bedrock-runtime` takes two steps: work out the base model ID, then turn it into an inference profile ID, which is the base ID with a prefix in front.

**Step 1: Find the base ID for the model's generation.**

For the Claude 4.6 generation and later, Amazon Bedrock uses this format, where the minor segment is optional:

```text
anthropic.claude-{name}-{major}[-{minor}]
```

Examples are `anthropic.claude-sonnet-4-6`, `anthropic.claude-sonnet-5`, `anthropic.claude-opus-4-7`, `anthropic.claude-opus-4-8` and `anthropic.claude-opus-5`.

Watch for one exception. Claude Opus 4.6 is written `anthropic.claude-opus-4-6-v1`, and it is the final Bedrock ID to carry `-v1`. Anthropic stopped using that suffix with Claude Sonnet 4.6.

For a model from before the 4.6 generation, the base ID on `bedrock-runtime` includes the snapshot date and ends in `-v1:0`:

```text
anthropic.claude-{name}-{major}-{minor}-{YYYYMMDD}-v1:0
```

Claude Haiku 4.5, for instance, is `anthropic.claude-haiku-4-5-20251001-v1:0`.

**Step 2: Add an inference profile prefix.**

Place a prefix such as `global.` or `us.` before the base ID and pass the result in the request:

```text
global.anthropic.claude-opus-5-5
```

The dated IDs of earlier models need a prefix as well, so this step applies to both generations. Before choosing `global.` or `us.`, look up the prefixes listed for your particular model, since they are given model by model.